Running Claude inside an Amazon Web Services (AWS) environment that the company already operates and governs is, by its own AI lead's account, Zendesk's most important security benefit. Zendesk reaches Claude via Amazon Bedrock to power the custom agents its customers build. The assessment appears in Anthropic's case study on Zendesk and belongs to Abhinay Kathuria, the company's Director of AI/ML.